Four surveyors at a land-mapping company use Claude in a private multi-person Slack chat, and one of them attached a Claude Tag Bundle meant for another team. The admin tool's developer asks what the tool can actually do to this conversation.

For a group direct message that is already set up, the Claude Tag API (beta, available to Claude Enterprise organizations only) permits little beyond reading:

| Request | Result |
| --- | --- |
| Setup request with no settings object | `200`, as for a read |
| Detach a Bundle that a person attached | Allowed |
| Settings in a setup request or an update | `400` |
| Attach a Bundle | `400` |
| Remove it | `400` |

So the tool can detach the wrong Bundle, which solves the surveyors' problem. It can't attach a replacement Bundle, change settings or remove the chat.